The built-in browser is a feature of Claude Cowork, Anthropic's product for collaborating with Claude on shared workspaces and long-running tasks. As the name says, the browser is included in Cowork itself. It sits alongside other Cowork features such as live artifacts, projects, scheduled recurring tasks, and letting Claude use the person's computer.